**Q: I'm new to the Claude Agent SDK. Tasks seem to have both a `subject` and an `activeForm`. Which one belongs in a live progress summary?**

Use both, depending on status. In a session with the Task tools, `subject` is the task's title and `activeForm` is the label for a task that is being worked on. A real-time summary counts the completed and in-progress tasks, shows `activeForm` for each `in_progress` task, and falls back to `subject` when that task has no `activeForm`. All other tasks show `subject`. In TypeScript, with `tasks` as your map of tasks keyed by ID:

```typescript
const items = [...tasks.values()];
const completed = items.filter((t) => t.status === "completed").length;
const inProgress = items.filter((t) => t.status === "in_progress").length;

for (const [id, task] of tasks) {
  const text = task.status === "in_progress" && task.activeForm ? task.activeForm : task.subject;
  console.log(`${id}. ${text}`);
}
```